**Where hooks live: `.claude/settings.json` or managed settings**

`.claude/settings.json`, kept in git, is where Anthropic's AI-native SDLC playbook (August 21, 2026) places a team's Claude Code hooks, the scripts that run before Claude acts. Non-negotiable hooks go elsewhere, in managed settings owned by the platform or IT admin, where individual engineers cannot switch them off. The playbook also warns that a hook in project settings doesn't run if Claude starts in a subfolder. Any gate that must always hold therefore belongs in managed settings.